An engineer at an online tutoring company, Rafael, finds that each new agent session takes a noticeable while to get going on his deployment of the Vercel self-hosted sandbox quickstart from `anthropics/claude-quickstarts`. He wants to know where the time goes and whether he can shorten it.

The delay comes from three steps in the webhook function. `Sandbox.create()`, `writeFiles()` and `npm install` together take 15 to 25 seconds before the function responds. The runner, the `runner/runner.mjs` script that executes the session's tools inside the Vercel Sandbox, is started detached. The quickstart gives one way to reduce the startup cost: bundle `runner/runner.mjs` with esbuild and upload the bundle. Doing so cuts about 10 seconds from cold start.